One more tool can look like pure gain, since it gives Claude another capability. The drawback appears as the list grows: in a Claude API request, too many tools can confuse the model. A developer about to add a definition should therefore ask whether the task at hand needs it and leave it out when it does not. This practice of keeping the set focused is known as limiting the tool count.